A game studio localizes dialogue with an agent on Claude Managed Agents (beta). The job hit its spending limit overnight, and a producer clicked Stop while it sat there. In the morning the developer granted more money, but one workflow run never picked up again.

The Stop click sent a `user.interrupt`. Changing or removing a session budget, the session's hard spend cap, resumes only the work that the budget paused. A workflow run paused by an interrupt stays paused through the update and gets no `workflow_run.status_running` event from it. This holds even when the interrupt arrived while the session was already at its budget.

Continuing the run takes two steps, in order. First change or remove the budget with a session update. Then send a `user.message` that asks the agent to continue its runs. Sent while the session is still at its cap, that message would be rejected with a 400 error.